A sales manager would like to see one representative's meetings between two dates, not the whole company's totals. Zoom offers a per-user report at `GET https://api.zoom.us/v2/report/users/{userId}/meetings`, and the Zoom plugin's usage-reporting guide in Anthropic's knowledge-work-plugins repository wraps it in a small function:

```javascript
async function getUserActivity(userId, fromDate, toDate) {
  const response = await axios.get(
    `https://api.zoom.us/v2/report/users/${userId}/meetings`,
    {
      params: { from: fromDate, to: toDate, page_size: 300 },
      headers: { 'Authorization': `Bearer ${accessToken}` }
    }
  );
  
  return response.data.meetings;
}
```

The user's ID goes in the URL path. The `from` and `to` parameters bound the date range, and the example sets `page_size` to 300. The results arrive in the `meetings` array of the response body, which the function returns. An admin or owner account with the `report:read` scope is required.